Two kinds of Claude data can be reached programmatically for security and compliance tooling. One is conversation content, and the other is activity events. The interface that exposes both is the Claude Compliance API, and Anthropic states that all 28 of the integrations it introduced for security and compliance tools, some then in preview or coming soon, are built on that API.